An organization sometimes needs one of its Claude API keys to stop working for a while, with the option of turning it back on later. The Claude API has an operation for that case: it switches the key off, and the key remains unusable until someone enables it again. This operation is the Disable API Key endpoint, part of the beta organization API, and it is reached by sending a POST request to `/v1/organizations/api_keys/{api_key_id}/disable`.